After releasing a new version of an insurance-claims agent, a product engineer wants to know which conversations were started from the old one. He has been guessing from creation dates.

List Sessions for Managed Agents on Amazon Bedrock (beta) answers this directly. Each listed session has an `id` beginning with `sesn_`, and an `agent` object holding just two things, the agent's `id` and the `version` that the session was created from:

```json
{
  "id": "sesn_011CZkZAtmR3yMPDzynEDxu7",
  "agent": {
    "id": "agent_011CZkYpogX7uDKUyvBTophP",
    "version": 1
  }
}
```

That excerpt shows a session created from version 1 of the agent. The list includes nothing else about the agent, and reading the session's own copy of the agent requires retrieving the session. He can also filter with the query parameters `agent_id` and `agent_version`; `agent_version` applies only when `agent_id` is also set.